In "Exploring AI's Impact on Your Curriculum", an exercise from Claude Academy's teaching AI Fluency course, the educator explores automation with Claude. The discussion covers which routine tasks in the educator's field AI currently automates and which it may likely automate soon. From there, the educator and Claude discuss how those automations may change which foundational concepts become more important for students and which become less important.